A small logistics startup wants software that can plan work, take actions and keep going for hours, and its technical lead, Ines, is tired of stitching together parts from separate vendors. She asks whether one place supplies the model and the machinery around it.

Anthropic presents the Claude Platform as that place. Its headline is "Build frontier agents on the Claude Platform," and it describes the offering as "Frontier models, harnesses, context management, and infrastructure designed to work together." For Ines, the relevant claim is that these four pieces are designed as a set. The model lineup has four entries: Fable 5.1 for long-running agents, Opus 5.5 for agentic coding and enterprise work, Sonnet 5.5 for coding and agents, and Haiku 5.5 as the fastest, most cost-effective model. She picks from those four according to the job.